**`CLAUDE_GATEWAY_IDP_CONNECT_BY_HOSTNAME`**

`CLAUDE_GATEWAY_IDP_CONNECT_BY_HOSTNAME=1`, set in the Claude apps gateway's environment (v2.1.331 or later), makes the gateway give its forward proxy the identity provider's (IdP's) hostnames. It works together with `oidc.use_proxy: true` in `gateway.yaml`. Leave the hosts in the IdP's discovery document out of `NO_PROXY` and `no_proxy`, and use `https` for every proxied IdP URL, because `http://` fails with `ECONNREFUSED_SSRF`. The gateway no longer checks where a proxied IdP hostname resolves, so the proxy must allow the IdP's hosts and refuse names resolving to loopback, unspecified (`0.0.0.0`), link-local, or cloud metadata addresses.

```yaml
oidc:
  use_proxy: true
```

```bash
export CLAUDE_GATEWAY_IDP_CONNECT_BY_HOSTNAME=1
```